**Briefing each board member on their own concerns**

A CFO cares most about revenue reconciliation, while a customer advocate wants the churn story. Handing each of them a slice of the same slides falls short of a personal pre-read. Having researched the whole quarter to build the deck, Claude Cowork can write individual pre-brief Slack messages shaped around what each person cares about most. The user asks for this in a follow-up prompt that says which topics belong to which board member.